**Q: Our shift lead keeps asking how long a line was stopped last week and when a reading changed. Can the Timebase Historian plugin for Claude answer that sort of thing?**

Questions like those belong to analyze-history, one of six skills in the Timebase Historian plugin listed in the Claude marketplace. The analyze-history skill reads and analyzes process history held in the Timebase Historian, a time series historian for industrial data. According to the plugin's listing, it covers trends, averages, minimum and maximum values, totals of running or stopped time, and when something changed. It also handles comparisons, either between tags or between periods, so one week can be set against another.